Marta maintains an inventory of the command-line tools on her team's build machines. For each tool she records where it comes from and how far back its version history goes. One machine has a program called `ant` that a colleague installed to work with Anthropic's API, and she wants to know its starting point.

That program is the `ant` CLI, Anthropic's command-line tool from the anthropics/anthropic-cli repository. Its initial release was version 1.0.0, dated 2026-04-08, so Marta can enter that version and date as the first line of its history. Version 1.1.0 came out the next day, 2026-04-09, and version 1.2.0 followed on 2026-04-16. When she compares machines, 1.0.0 marks the original build of the `ant` CLI, and every higher version number is a later release.